**Q: Every time I start fresh in Claude Code, it has to work out my project's commands and layout again. Where can I put that so it sticks?**

Put it in your CLAUDE.md file. That file is where information belongs when Claude Code should remember it across sessions, and it spares Claude from rediscovering things from scratch. A CLAUDE.md file can have sections for commands, important notes and architecture, for example.

The conversation itself is not the place for lasting information. It lives in the context window, Claude's finite working memory. The `/clear` command removes everything from that context, and compaction, whether automatic or run with `/compact`, summarizes it and can lose details.